`callZoomAPI(url, options, maxRetries = 5)` is the JavaScript retry function in the Zoom Plugin's rate-limits reference. On a 429 response it checks for `Retry-After`, the header sent on a daily limit, and waits until that date. Without the header it applies exponential backoff of `Math.pow(2, attempt) * 1000` ms plus up to 20% random jitter. When attempts run out, it throws `'Max retries exceeded'`.

```javascript
async function callZoomAPI(url, options, maxRetries = 5) {
  for (let attempt = 0; attempt < maxRetries; attempt++) {
    const response = await fetch(url, options);
    
    if (response.status === 429) {
      // Check for Retry-After (daily limit)
      const retryAfter = response.headers.get('Retry-After');
      if (retryAfter) {
        const retryDate = new Date(retryAfter);
        const waitMs = retryDate - Date.now();
        console.log(`Daily limit hit. Retry after: ${retryAfter}`);
        await sleep(waitMs);
        continue;
      }
      
      // Per-second limit - use exponential backoff
      const delay = Math.pow(2, attempt) * 1000;
      const jitter = delay * 0.2 * Math.random();  // 20% jitter
      console.log(`Rate limited. Retrying in ${delay + jitter}ms`);
      await sleep(delay + jitter);
      continue;
    }
    
    return response;
  }
  
  throw new Error('Max retries exceeded');
}
```